Between 0.5% and 1% of revenue is described as common practice when setting a dollar materiality threshold for income statement items. Such a threshold marks the amount above which a variance requires investigation, and it should follow the size of the organization rather than a universal figure. That guidance appears in the variance-analysis skill, part of the finance plugin in Anthropic's anthropics/knowledge-work-plugins repository.